**How Loops rows are keyed in Claude Code's `/usage`**

A Loops row in the `/usage` plan breakdown describes one `/loop` or other session-scoped scheduled task that ran recently in a terminal session. Claude Code keys that row by the task's prompt. As a result, stopping a loop and then re-creating it does not split it in two: it remains a single row. Loops rows require Claude Code v2.1.242 or later and a Pro, Max, Ultra, Team, or Enterprise plan.